**When a Claude thread continuation comes back 404, is resending the identical request the right move?**

Check the error code first. In the message threads beta of the Messages API (header `message-threads-2026-08-12`), a 404 with code `thread_not_found` on a continue request says the API can no longer continue that thread. The remedy is a replay, which starts a new thread:

1. Send a request with `"thread": {"type": "create"}`.
2. Put the full conversation in it, including the new messages you were trying to send, plus `system` and `tools`.
3. Use that response's `id` as `previous_message_id` on the next continue request.

The SDK thread helper (`client.beta.messages.thread(...)` in Python) performs this replay automatically, so you write these steps yourself only when you set the `thread` field by hand.